A business intelligence developer at an insurance broker is designing a table of daily Claude chat project activity. He needs one column to match rows from day to day and another that managers can read at a glance.

Get Chat Project Usage, the Claude API's beta endpoint at `GET /v1/organizations/analytics/apps/chat/projects`, supplies both. Each row in the response's `data` array identifies its project with two strings. `project_id` is a tagged identifier, meaning an ID with a recognizable prefix, such as `claude_proj_...`. `project_name` is the name of the project.

He can join on `project_id` and display `project_name`. The same tagged ID also narrows a request to one project through a filter written as `filter[]=project_id:` followed by the `claude_proj_...` value, and results are sorted by project ID by default. The endpoint is available on a Claude Enterprise plan and needs an API key with the `read:analytics` scope.